**Q: Design plugin in Claude Cowork: /research-synthesis vs /design-handoff. Which does what?**

They take different inputs and produce different documents. `/research-synthesis` is the one for user research: it clusters interview transcripts into themed findings and attaches supporting quotes. `/design-handoff` is for passing work to engineering: it turns a design into a developer handoff spec. So a researcher with a folder of interview transcripts wants `/research-synthesis`, and a designer whose design is ready for developers wants `/design-handoff`. Both skills ship with the Design plugin for Claude Cowork, so you need the plugin added to use them. If your admin manages plugins, it may not be available to you yet; interview synthesis still works from an ordinary prompt in that case.